A developer stuck on Zoom SDK logs or a Web Tracking ID, the value of the `x-zm-trackingid` header that lets Zoom support trace a session, should send the ID along with the relevant logs when asking for assistance. The "SDK Logs & Troubleshooting" file of the Zoom plugin, in Anthropic's knowledge-work-plugins repository, names two channels for that request: a post on the Developer Forum at https://devforum.zoom.us/, or a support ticket opened at https://devsupport.zoom.us/.